The `claim-chart` skill of Anthropic's claude-for-legal litigation-legal plugin bases its civil element chart for negligent misrepresentation on Restatement (Second) of Torts § 552, naming justifiable reliance and pecuniary loss. For New York matters the skill records a further requirement: contemporaneous privity, or a relationship "so close as to approach that of privity". It cites *Credit Alliance Corp. v. Arthur Andersen & Co.*, 65 N.Y.2d 536 (1985), as the authority for that New York formulation.